`thinking` is a top-level object in a Claude Messages API request body (`POST /v1/messages`), and setting its `type` to `"adaptive"` selects adaptive thinking. Anthropic's example for the beta endpoint does this with the model `claude-opus-5-5`. In that example the object has no key other than `type`, and it sits at the same level as `model`, `messages` and `max_tokens`.

```json
"thinking": {
  "type": "adaptive"
}
```